**Tool search tool: the flow after setup**

Once configured in a Claude API request, the tool search tool follows four steps on Claude 4.5 and later models:

1. Claude issues a search when it needs additional tools.
2. The API runs that search and returns the matching tools as `tool_reference` blocks.
3. The API automatically expands the references into full tool definitions.
4. Claude selects from the discovered tools and calls them.

Steps 2 and 3 are handled by the API, while steps 1 and 4 are Claude's decisions.